Mean scores in an eval hillclimb for a Claude app leave out runs that failed or were cut short, yet the reader still sees how many such runs occurred, as a count next to the mean. The runs handled this way are the errored and truncated attempts, and the rule applies to any custom hillclimb results page that compares variants across rounds in addition to `report.html`.